**Q: I just started in growth marketing and keep hearing the job is changing because of AI tools. Where does Anthropic's Austin Lau think the role is headed?**

Toward something close to product management. Lau, a growth marketer at Anthropic who built his own ad tools with Claude Code, sees the role evolving rapidly. "I think growth marketing is going the way of almost like a product manager," he said in Anthropic's January 26, 2026 article. His reasoning is that growth marketers can now do more than run campaigns: "We're not only able to execute on campaigns, we're able to actually build products in order to help us achieve our targets." His own Figma plugin and Google Ads copy workflow were built without him writing code.